`external_key_ids` is an optional map inside `cmek` (the customer-managed encryption key control) when its `type` is `"enabled"`, in the Claude API's beta Update Google-Managed Data Controls request for Claude on Google Cloud's Agent Platform. It is keyed by region code, such as `us` or `eu`. An External Key ID (`ekey_...`) sets that region's key, `null` removes it, and an omitted region keeps its key. At least one region must have a key while the control is on.

```json
{"cmek": {"type": "enabled", "external_key_ids": {"us": "ekey_01SDCCSbTxrXDpWc1phhtcfK", "eu": null}}}
```

This body sets the `us` key and removes the `eu` key.